Claude, as Anthropic presents it on its customer support solutions page, offers support teams three benefits. The first is helping customers faster with intelligent conversation routing. The second is delivering personalized responses in any language, across any channel. The third is cutting resolution times and support costs while increasing customer satisfaction. These are Anthropic's own claims about what Claude does for support work.